Handing a subtask to a subagent, a separate agent instance in a Claude Agent SDK application, happens through a tool call, and that tool can be auto-approved like the others. The auto-approve list is `allowedTools` in the TypeScript `query()` options and `allowed_tools` in Python. In the TypeScript array below, the entry that covers subagent invocation is `"Agent"`, the name of the tool that Claude uses to delegate.

```typescript
options: {
  // Auto-approve these tools
  allowedTools: ["Read", "Grep", "Glob", "Agent", "Bash(npm test *)"]
}
```